**Q: Is the Active sessions page in Claude only for kicking off other devices? I thought the main menu was the only way to log out of the one I'm using.**

The page works for your current device too. Open Settings > Account in Claude and scroll to Active sessions, which the updated Settings layout calls "Where you're logged in." From there:

1. Find the session marked as Current.
2. Click the three-dot menu (⋮).
3. Select "Log out."
4. Confirm your choice.

Doing this works the same as logging out from Claude's main menu, so you can use whichever route is more convenient.